**The Protocol tab in the MCP Inspector web client**

The Protocol tab presents the JSON-RPC transcript of an MCP connection in the MCP Inspector's graphical web client. Each request is paired with its response, and notifications appear inline. MRTR rounds are grouped so that they read as one conversation, and spec errors are rendered by class. It is one of three tabs, with Network and Console, that show the same traffic at different levels of detail.